**Job IDs in running and late results**

A job ID, or whatever identifies the work, belongs in the `content` of a running result, the `tool_result` with `"status": "running"` that makes a Claude API call async. In `Started job 12. The tests are still running.`, the number 12 plays that role. Claude needs it when another of your tools takes such an ID, as a cancel tool might. If several calls run simultaneously, restate the ID in each late result (a result sent afterward), which can help Claude link output to its call.